# Comparing Tokens and Identities in the Claude Code GitHub Action

Several credentials and accounts come up when setting up `anthropics/claude-code-action`, and each solves a different problem.

| Credential or account | Role | Point to remember |
|---|---|---|
| `GITHUB_TOKEN` generated in a workflow | Posts from automation | An @claude comment posted with it triggers nothing |
| Personal Access Token (PAT) or your own app token | Posts the triggering comment | A PAT acts as a regular user |
| `github_token` input | Token that Claude operates with | Alternative to the Claude GitHub app |
| GitHub App installation token | Limited access | Cannot reach the `/user` endpoint |
| `bot_id` and `bot_name` inputs | Identify the bot | Default to Claude's bot credentials |
| Custom user | Issue assignee | Needed in private organization repositories |

The first two rows stem from a GitHub security feature: to prevent infinite loops, the `github-actions` user cannot trigger subsequent workflows. Switching to a PAT or a separate app token resolves it.

The installation token's limit explains the error "403 Resource not accessible by integration", raised when the action tries to fetch the authenticated user's information. Agent/automation mode workflows are typically the only ones affected, since interactive @claude workflows use the comment author's information. The `bot_id` and `bot_name` inputs avoid the API lookup. Neither has to be set for the default claude[bot]. For a custom bot, specify both: its GitHub user ID in `bot_id` and its username in `bot_name`.

The custom user addresses assignment. Assigning @claude to an issue should work in a public repository. A private organization repository accepts only assignees from its own organization, and Claude isn't a member.